Two questions deserve answers before a customer's API key is retired from your product. Will you cover their use of Claude Managed Agents, billable code execution and Message Batches, none of which can be billed to a customer? And can their traffic run inside your organization, counted against your rate limits and governed by your data terms? Both consequences come with moving the customer to Linked billing, a beta feature of Claude Platform OAuth.